Privacy policies change, which means a single reading does not stay current. A scientist who intends to share data with an AI tool should therefore read its policy beforehand and return to it now and then. An AI can help answer questions about the document, and the reader can validate those answers personally. This is the key takeaway of the privacy policy lesson in Claude Academy's beta course AI Fluency for Scientists.